**Q: An engineer moved out of our platform group last week, yet filtering earlier skill usage by that group still seems to include her. Shouldn't the filter use current membership? Also, which id format does it want?**

It doesn't use current membership. On the Claude API's `GET /v1/organizations/analytics/skills` (Claude Enterprise plan), the `rbac_group_id` filter uses time-of-usage attribution: it matches users who held the group at any point during each covered UTC day. Her usage counts for every day on which she held the group, including a day when she left partway through.

For the value, pass either the tagged id (`rbac_group_...`, as emitted in responses and by the spend-limits API) or a bare group UUID:

```http
GET /v1/organizations/analytics/skills?date=2026-03-10&filter[]=rbac_group_id:{id}
```